# Pre-launch checklist for `sessions.create` with GitHub code (TypeScript)

Work through these items before starting a Claude Managed Agents session that needs GitHub repositories.

**1. The agent's built-in tools are set.** A typical GitHub agent on `claude-opus-5-6` lists this `tools` entry alongside its GitHub `mcp_toolset`. It enables the built-in toolset by default and disables the two web tools:

```ts
{
  type: 'agent_toolset_20260401',
  default_config: { enabled: true, permission_policy: { type: 'auto' } },
  configs: [
    { name: 'web_fetch', enabled: false },
    { name: 'web_search', enabled: false },
  ],
}
```

**2. The repository goes on the session.** Mounting is part of session creation, not of the agent definition.

```ts
const session = await client.beta.sessions.create({
  agent: agent.id,
  environment_id: envId,
  vault_ids: [vaultId],
  resources: [
    {
      type: 'github_repository',
      url: 'https://github.com/owner/repo',
      authorization_token: process.env.GITHUB_TOKEN,
      checkout: { type: 'branch', name: 'main' },
    },
  ],
});
```

`vault_ids` attaches the vault whose credential provides MCP auth.

**3. Each entry has its three required fields.** Confirm `type`, `url` and `authorization_token`.

**4. The defaults are acceptable, or overridden.** `mount_path` and `checkout` may be left out. An entry with neither clones the default branch into `/workspace/<repo-name>`.

**5. Every repository the task touches is listed.** A session can mount several, with one `resources` entry per repository.

**6. The list is final.** Repositories remain attached for as long as the session lives. Adding, removing or replacing one means creating a new session, so a missing repository is best caught at this step.